Setting up a new environment for a ferry-timetable assistant involves a command-line tool with two chores: print the Claude model IDs on offer, and fetch the record of the one that the assistant is configured with. So far the first chore prints a text file that someone last edited months ago.

The Models API, reached through `client.Models` in the Anthropic C# SDK, covers both:

```csharp
var page = await client.Models.List();
await foreach (var m in page.Paginate()) { Console.WriteLine(m.ID); }
var one = await client.Models.Retrieve("claude-opus-5-6");
```

`List()` returns a page of models. Calling `Paginate()` on that page gives a sequence to iterate with `await foreach`, and each item exposes its `ID`. `Retrieve` suits the second chore: given a known model ID such as `claude-opus-5-6`, it fetches that model alone.